**Q: I'm a first-time manager and have a new hire starting soon. Is there anything in the Claude marketplace that could help me plan their first few months?**

The Human Resources plugin, listed in the Claude marketplace on claude.com, covers onboarding, which is the work of bringing a new hire into a role. Its listing illustrates this use with the prompt "Create a 30-60-90 day onboarding plan for a new product manager." The example specifies both the format of the plan, organized around 30, 60 and 90 days, and the role it is for, a product manager. Onboarding is one of the people operations that the listing says the plugin streamlines, and the plugin is added through the "Add to Claude" button on its page.